If `/effort` in Claude Code has lost its Ultracode toggle, typing `ultracode` launches nothing, and neither the `/workflows` progress view, the workflow commands, nor the `/workflow-authoring` skill can be used, these are the combined effects of one change: dynamic workflows, the scripts that orchestrate many subagents, have been disabled. Any run that was in progress at that moment is unaffected and continues.